# Reference Card: Reading the `status` of a Managed Agents Session

Claude Managed Agents offers five operations on a session that already exists: retrieve, list, update, archive and delete. They are beta features, used with the beta header `managed-agents-2026-04-01`, and they are in beta on four platforms: the Claude API, Amazon Bedrock, Claude Platform on AWS, and Claude Models on Google Cloud (Anthropic managed).

Retrieving a session shows its status. In the Python SDK, with an existing `client` and `session`:

```python
retrieved = client.beta.sessions.retrieve(session.id)
print(f"Status: {retrieved.status}")
```

| Value | What it tells you | What it does not tell you |
| --- | --- | --- |
| `idle` | The agent awaits input, such as a user message or a tool confirmation. | That the job is finished. |
| `running` | The agent is actively executing. | How the work will turn out. |
| `rescheduling` | A transient error happened and a retry is under way automatically. | That the session has ended. |
| `terminated` | The session is over. | That the work succeeded. |

**Notes on `idle`.** Several situations share this value. A session created without `initial_events` begins here before doing anything. A session paused for a tool confirmation sits here, and so does one that has completed its work. A workflow run may also still be open while the session shows `idle`, so the value cannot serve as a completion signal on its own.

**Notes on `terminated`.** Two causes lead to it: an unrecoverable error, or archiving the session. Successful completion is not one of them, so code that waits for `terminated` to collect results is watching the wrong status.